The two-argument form of `addTool()` on the Anthropic Java SDK's beta `MessageCreateParams` builder accepts a tool class followed by `JsonSchemaLocalValidation.NO`. That second argument stops the SDK from checking, on the client, the JSON schema it derives from the class. The Claude API then does the checking for that tool. Here `GetWeather` is a Java class that defines a weather tool:

```java
import com.anthropic.core.JsonSchemaLocalValidation;
import com.anthropic.models.beta.messages.MessageCreateParams;
import com.anthropic.models.messages.Model;

MessageCreateParams.Builder createParamsBuilder = MessageCreateParams.builder()
    .model(Model.CLAUDE_OPUS_5_6)
    .maxTokens(2048)
    .addTool(GetWeather.class, JsonSchemaLocalValidation.NO)
    .addUserMessage("What's the temperature in New York?");
```

The setting covers only the tool passed in that call.